Adding new material to a financial advisor's CRM from inside Claude relies on a set of named tools. For contacts there are `CreateContact` and `AddRelatedContact`, and for tags there are `CreateTag` and `AddTag`. Other record types have `CreateComment`, `CreateNote`, `CreateEvent`, `CreateTask`, `CreateOpportunity`, `CreateProject`, `CreateWorkflow` and `CreateCustomObject`. All twelve appear among the tools of the Wealthbox connector, the Claude marketplace listing for the Wealthbox CRM.